**Specification: a warehouse inventory analyst on Claude Fable 5.2**

**Purpose.** The agent studies stock files through the Claude API and reports in YAML. It runs on Claude Fable 5.2, one of the Claude 4.6 and later models, none of which accept a prefilled last assistant turn (a partial reply for Claude to continue).

**Initiative.** Planners want analysis by default and file changes only when they ask outright. The system prompt includes:

```text
<do_not_act_before_instructions>
Do not jump into implementation or change files unless clearly instructed to make
changes. When the user's intent is ambiguous, default to providing information, doing
research, and providing recommendations rather than taking action. Only proceed with
edits, modifications, or implementations when the user explicitly requests them.
</do_not_act_before_instructions>
```

**Report format.** The first approach to try is a prompt that describes the structure, backed by retries, because Claude 4.6 and later models can reliably match complex schemas on request. Structured outputs, designed to hold responses to a given schema, are the second option.

**Refusals.** No prefill is used to push past unnecessary refusals. Claude 4.6 and later models are much better at appropriate refusals, and clear prompting in the `user` message should suffice.

**Reminders.** In very long conversations, the note that restates the analyst role and refreshes context is added to the user turn.

**Future growth.** If the agent becomes part of a more complex agentic system, two further ways to supply context are worth considering. Current warehouse details can live in a tool that the system exposes, or encourages Claude to call, according to a heuristic such as turn count. The details can also be injected during context compaction.